Luis is building an internal assistant on the TypeScript Agent SDK. He wants a different response style, but each attempt from inside the session is refused because the session doesn't load the file where that choice would be stored.

Claude Code saves an output style chosen with `/output-style <style>` or `/config outputStyle=<style>` to `.claude/settings.local.json`. A session whose setting sources exclude `local` never reads that file, so the switch is refused. There are two fixes.

First, add `local` to the session's setting sources and switch again. That means `settingSources` in the Agent SDK, or the `--setting-sources` value in the CLI.

Second, set the `outputStyle` key in a settings file the session does load, such as the project's `.claude/settings.json` or `~/.claude/settings.json`. In the TypeScript Agent SDK, which is Luis's case, set `outputStyle` inside the inline `settings` object instead.